An `agent.thread_context_compacted` event on the primary thread signals a risk for anyone who hopes to read a run's dynamic workflow in Claude Managed Agents (beta). The agent prints a workflow from its own context, and after this event that context may no longer include the workflow it started the run with. Loss is possible, not certain. If the agent turns out not to have it, the API holds no fallback copy, and analysis continues from the run's events and threads.